**Choosing how to pay for Claude Code: a decision guide**

Kashyap Coimbatore Murali's Claude Code ROI guide, the file `claude_code_roi_full.md` in the anthropics/claude-code-monitoring-guide repository, compares three subscriptions with pay-per-token API billing. The prices below are the ones the guide listed.

*An individual developer who wants a predictable bill.* The guide matches this person to Claude Pro, at $20/month with 1x usage limits.

*A heavy user.* Claude Max 5x costs $100/month and carries 5x usage limits. The guide sizes it for people sending 50-200 Claude Code prompts per 5 hours.

*A power user.* For 200-800 Claude Code prompts per 5 hours, the guide points to Claude Max 20x, at $200/month with 20x usage limits.

Annual discounts may be available on the subscription plans, according to the guide.

*A team building custom integrations or running batch processing.* API usage is the option the guide considers best here. It is billed per token, and the total depends on which model does the work. The guide listed these rates per million tokens:

| Model | Input | Output | The guide's description |
|---|---|---|---|
| Haiku 3.5 | $0.80 | $4.00 | fastest, cheapest |
| Sonnet 4 | $3.00 | $15.00 | balanced performance |
| Opus 4 | $15.00 | $75.00 | most capable |

*A developer who uses Claude Code regularly and is torn between Max and the API.* The guide says Max subscriptions are often more predictable than API costs in this case. Its reasoning is that individual developers can't control API optimizations like prompt caching, so a subscription is simpler for daily development work.